**Can my Admin API key archive a federation issuer?**

*I have an Admin API key, so I figured I could use it to archive one of the trusted OIDC identity providers in our Claude API organization. Right?*

No. The Archive Federation Issuer endpoint, `POST /v1/organizations/federation_issuers/{federation_issuer_id}/archive`, does not accept Admin API keys. It requires an OAuth access token that has the `org:admin` scope. There are two ways to get one. The first is to log in from the command line and request the scope:

```bash
ant auth login --scope org:admin
```

The second is to obtain the token through a workload identity federation rule. Whichever route you take, send the resulting token as the bearer credential in the `Authorization` header of the archive request.